A new hire on a state court's software team opens the coding assistant for the very first time on her Mac. Before any login prompt appears, it stops with `Unable to connect to Anthropic services`.

On a device meant for Claude for Government, where Claude Code is in early access, this message at first start means that two managed settings did not reach Claude Code from a system-level location:

```json
{
  "forceLoginMethod": "gateway",
  "forceLoginGatewayUrl": "https://<claude-for-government-host>/gateway-api"
}
```

These are the sign-in keys from the full managed settings. They are enforced only from a system file, a macOS configuration profile, or a machine-level Windows policy. Her administrator checks the location for macOS: the file `/Library/Application Support/ClaudeCode/managed-settings.json`, or a configuration profile for the `com.anthropic.claudecode` managed preferences domain. Once the settings are in the right place, she starts Claude Code again.